Checking campaign results, listing ads or reviewing an account through Claude requires no write to the ad account. In the Toffu marketing plugin for Claude, that work falls to the read-only group: `query_campaign_performance`, `creative_report` and `account_health`; the listing tools `list_entities`, `list_campaigns`, `list_ad_sets` and `list_ads`; and `get_account_context`, `get_task_result` and `api_request`. A write attempted through the last of these does not go through, because `api_request` handles reads only and refuses writes.